**Designing my agent loop: in one turn Claude might call my `get_inventory` function and also run code in Anthropic's sandbox. In what order do the results show up?**

Yours goes first. When Claude calls one of your client tools (a tool your application executes, like `get_inventory`) alongside the code execution tool, the Claude API returns the code execution call without its result. The sequence is:

1. The response contains your client tool call and the code execution call, with no code execution result.
2. Your application runs `get_inventory` and sends back the `tool_result` blocks for its client tools.
3. A later response delivers the code execution result.

Build the loop so that it never waits for the sandbox output before answering the client tool call, because that output comes only after your `tool_result` blocks are sent.